**Building a multisheet workbook with real formulas**

Some spreadsheet jobs involve several sheets and formulas that go well beyond the trivial. Claude Opus 5 can create workbooks of that complexity and operate on them, and it also turns out slide decks with good structure. Formatting requirements need to be stated: whatever particular template or style the spreadsheet or deck must use should be supplied to Claude Opus 5 in the prompt.